**Blocking Claude's simulator tools while developers keep the pane**

An administrator may want developers to continue tapping through their apps in the iOS Simulator pane while Claude loses its simulator tools, with no way for a user to reverse that inside the app. Claude Code Desktop on macOS, where the pane is in public beta, has a managed setting with exactly this effect. Manual taps in the pane still work, Claude's tools are blocked, and no in-app override exists. The setting is named `disableMobileSimulatorTools`.